The `messages` array has to retain all `pause_turn` responses of a Claude API turn, in the order they arrived. `pause_turn` is returned when the API pauses the loop that runs server tools, and a continuation contains only new content. It does not repeat what earlier responses held. A request that drops an earlier paused response therefore loses that work, and it can also fail with a 400 error.